The published system prompt for Claude Haiku 4.5 is the one the model uses in two places: on claude.ai and in the Claude apps. Readers can find it in the system prompts release notes of the Claude Platform documentation, at https://platform.claude.com/docs/en/release-notes/system-prompts/overview#claude-haiku-4-5. The `#claude-haiku-4-5` fragment at the end of that link points to this model's entry.